**Code review: the per-cell record in a Claude eval harness (Python)**

The change adds a record for each *cell* (one Claude model at one effort level) tested in a cost-reduction search. The class is the team's own and uses no SDK types.

```python
from dataclasses import dataclass

@dataclass
class CellRecord:
    model: str
    effort: str
    score: float
    cost: float
```

**Comment 1.** Each probe answers to four rules: one run is pass/fail evidence and not a ranking, the effort dial must be confirmed alive before a higher-effort step is credited, cost readings are cache-cold, and the billing basis is stated. These fields support none of them.

**Comment 2.** `cost` hides the cache state. Claude's prompt cache is per-model, and on the Messages API top-level effort shapes the rendered prompt, so cells cannot be assumed to share cache. An unwarmed reading exceeds production cost by the cache rate. Warm each cell or flag the reading as cold.

**Comment 3.** `cost` also hides the accounting. Our ledger may treat cache reads and writes differently from the API, which bills exact token counts from the cache breakpoints. The same run can differ materially between the two. Verify the ledger's cache pricing before anyone quotes absolutes, and prefer ratios between cells that share a basis.

**Comment 4.** A single `effort` value is correct only if the runner never changes effort within a measured session. Otherwise cache invalidation noise enters that arm's cost.

Suggested revision:

```python
@dataclass
class CellRecord:
    model: str
    effort: str
    score: float
    repeats: int
    cleared_floor: bool
    thinking_tokens_per_case: float
    output_tokens_per_case: float
    tool_rounds_per_case: float
    cost: float
    cache_warmed: bool
    billing_basis: str
```